**Field guide: what a result message reveals in the Claude Agent SDK for TypeScript**

A result message closes a turn. Suppose a user of a remote chat client sends three messages quickly. The first two are merged into one turn, and the third is still queued when that turn ends. The result can answer several questions about this.

| Question | Field | Added in |
|---|---|---|
| Which messages did this turn answer? | `user_message_uuids` | 0.3.259 |
| Will another result follow? | `queued_turn_count` (optional) | 0.3.243 |
| Which message triggered a failed turn? | `user_message_uuid` (optional, on error results) | 0.3.246 |
| Where did remote latency go? | four optional timing fields on success results | 0.3.260 |

In the example, `user_message_uuids` names both merged messages, so the client can match the reply to each. Version 0.3.259 put the field beside `user_message_uuid` on the turn's first reply frame as well as on the result. The `queued_turn_count` value counts the queued user sends still pending when the result was produced, which here is the third message, and it tells the client to expect another turn and result.

Had the turn failed, `user_message_uuid` on the error result would link the failure to the message that triggered it. Version 0.3.246 also placed that field on the first assistant message or `stream_event` of each turn, and 0.3.260 added it as an optional field to `thinking_tokens` system messages, which ties thinking progress to the triggering message.

The timing fields for remote-session latency breakdowns are `first_content_frame_ms`, `first_stream_post_ms`, `first_stream_post_ack_ms` and `first_stream_post_wall_ms`.